Lunch service ends at a restaurant group, and the developer of its inventory agent has a quiet half hour to change where uploads are kept. He is tempted to recreate the containers immediately.

On a Docker Compose stack for self-hosted Claude Managed Agents, every change to `files.store` (the Files API preview's file store setting) follows a sequence:

1. Stop the clients and, from a separate terminal, confirm that no session is `running`.
2. Wait 1 minute longer than `CMA_SANDBOX_MAX_IDLE`, or 2 minutes if it is unset, so idle sandboxes save their memory store files.
3. Restart from the Compose terminal:

```bash
docker compose stop sandbox
docker compose up -d --force-recreate cma-server sandbox
```

4. Check the store test with `docker compose logs cma-server | grep 'file store'`.
5. Check that `docker compose logs sandbox` shows `sessions get their files under /mnt/session`.

Clients start again only after both checks pass.